**Helm and Docker Compose side by side: MCP tunnel maintenance in Claude Enterprise**

The two install methods for an MCP tunnel share log messages and differ in commands. The renewal steps here assume that the setup component issues the server certificate. Helm commands use the install name `mcp-tunnel`, so substitute yours if it differs. Research preview tunnels need release 3.0.0 or later.

On Helm, a manual renewal is a one-off Job made from the renewal CronJob:

```bash
kubectl -n mcp-tunnel create job renew-now --from=cronjob/mcp-tunnel-cert-renew
kubectl -n mcp-tunnel wait --for=condition=complete job/renew-now --timeout=120s
kubectl -n mcp-tunnel logs job/renew-now
kubectl -n mcp-tunnel delete job renew-now
```

On Docker Compose, it is one command, run in the deployment directory of the first host and never on an added host:

```bash
docker compose run --rm -T setup renew-cert --output=dir:/data --renew-before=720h
```

Either way, `certificate renewal completed successfully` marks a renewal, and `not yet due for renewal; skipping` means that the certificate has more than 30 days to run.

| Task | Helm | Docker Compose |
| --- | --- | --- |
| Start using the new certificate | Delete every pod still in `Init` so that it restarts. | Copy the certificate to any added hosts. |
| Find what blocked the daily renewal | Read the logs of the CronJob's failed Jobs, and check the `cert-renew` egress policy rule. | Check the renewal schedule. |
| Free room on a tunnel at capacity | Stop an unneeded tunnel client, which you can do by lowering `gateway.replicaCount` and applying the change. | Stop an unneeded tunnel client. |

Both methods should stay below the tunnel maximum for tunnel clients. A Helm install that has to run at the limit needs a changed rollout strategy.